**Annotated listing: turning a Go map of prompts into a Claude message batch**

The listing below starts from `prompts`, a `map[string]string` of record keys to prompt text, and submits all of it to the Message Batches API, which processes Messages API requests asynchronously. `client` and `ctx` already exist.

```go
var reqs []anthropic.MessageBatchNewParamsRequest // (1)
for key, prompt := range prompts {
    reqs = append(reqs, anthropic.MessageBatchNewParamsRequest{
        CustomID: key, // (2)
        Params: anthropic.MessageBatchNewParamsRequestParams{ // (3)
            Model:     "claude-opus-5-6",
            MaxTokens: 16000,
            Messages: []anthropic.MessageParam{
                anthropic.NewUserMessage(anthropic.NewTextBlock(prompt)),
            },
        },
    })
}
batch, err := client.Messages.Batches.New(ctx, anthropic.MessageBatchNewParams{Requests: reqs}) // (4)
if err != nil {
    log.Fatal(err)
}
fmt.Println(batch.ID, batch.ProcessingStatus) // (5)
```

1. This slice is the middle of three nested types. Each element pairs a label with a request body.
2. `CustomID` is a string that returns with the request's result. Results arrive in any order, so the map key stored here is how an answer finds its record again. Every item from `stream.Current()` on `ResultsStreaming` carries this `CustomID` next to a `Result`. Position in the stream says nothing about which request an item belongs to.
3. The innermost type is `MessageBatchNewParamsRequestParams`. It shares most fields with `MessageNewParams`, the type for a single Messages call, but a `MessageNewParams` value can't be placed here.
4. The outermost type, `MessageBatchNewParams`, wraps the slice in its `Requests` field.
5. Nothing that Claude wrote is in `batch`. It is a handle to the job: `ProcessingStatus` tells what state the batch is in, and `ID` is the value that later `Get` and `ResultsStreaming` calls need, so it is worth saving.